**`managedMcpServers` as managed policy**

The Claude Desktop on 3P key `managedMcpServers` generates Claude Code managed policy for Code sessions, which a separately deployed Claude Code policy can replace. If at least one entry isn't `policy-only`, it sets `strictPluginOnlyCustomization` to `["mcp"]`. Each server's per-tool `toolPolicy` values become rules against the matching `mcp__<server>__<tool>` names: `blocked` becomes `permissions.deny`, and `ask` becomes `permissions.ask`. A value of `allow` doesn't pre-approve the tool in local Code sessions or in Code sessions on an SSH host.